A museum exhibit research agent is being moved to Claude Managed Agents on Claude Platform on AWS. The migration list says "recreate the storage location setting," and the engineer can't find anywhere to enter it.

The setting is workspace geo, which controls where data is stored at rest and where endpoint processing such as code execution and image transcoding occurs. Claude Managed Agents respects the workspace geo configured in the Claude Console.

On Claude Platform on AWS, workspace geo is not configurable, so there is nothing to recreate. Managed Agents sessions on that platform run with workspace geo `"us"`, which is currently the only available workspace geo. Where the agent's model requests are served is a separate, independent matter: that is set with `inference_geo` in the agent's model configuration, on Claude 4.6 and later models.